Before removing two old tools from her law firm's Claude Enterprise workspace, knowledge manager Adaeze wants to know what else disappears. One tool is a Plugin the firm owns. The other is a Plugin a paralegal owns and has shared with colleagues.

The Delete Plugin endpoint of the Plugins API, `DELETE /v1/organizations/plugins/{plugin_id}`, treats the two differently. Deleting the organization-owned Plugin also removes its installation settings, so they don't survive the Plugin. Deleting the member-owned Plugin withdraws its shares, and the paralegal who owned it no longer has it either.

In both cases the Plugin and all of its versions are gone permanently. Adaeze should therefore warn the paralegal and the people it was shared with before deleting the second one. For the firm's own Plugin, setting its organization-wide installation setting to `not_available` is the reversible alternative, provided any group settings are also removed or changed.